# Email to a new teammate: upgrading our research assistant from Claude Sonnet 5

Hi Tomás,

You're taking over the move of our research assistant from Claude Sonnet 5 to Claude Opus 5.6. It calls the Messages API through LiteLLM on Microsoft Foundry, so start with access.

Make sure the platform offers the model before you touch the ID. Foundry needs a deployment hosted on Anthropic. Then set the ID to `claude-opus-5-6` and update LiteLLM, the SDK, or anything else that must recognize it. If we ever use Amazon Bedrock, the platform check there is the endpoint and regional prefix. Because we use a cloud platform, we must also meet the Claude Opus 5.6 data retention requirement. It applies equally to organizations with zero data retention (ZDR), from any starting model.

Among the request changes, these five are the same from Claude Sonnet 5, Claude Opus 5, 4.8, and 4.7:

1. Take out the `disabled` thinking type.
2. Switch forced tool use to `auto`.
3. Move computer use to the toolset and update the agent loop.
4. Set the effort level explicitly.
5. Keep each batch request within 128,000 output tokens.

We use the advisor tool, so choose a supported advisor and expect its advice to be encrypted. Claude Opus 4.8 and 4.7 code has that step too, while Claude Opus 5 code checks its fast mode requests.

On the response side, handle thinking blocks in every Claude Opus 5.6 response and budget for their tokens. Our interface shows the text between tool calls, so ask for summaries with `display` (`display_` in Ruby, `Display` in C# and Go). Streaming summaries, using LiteLLM, or having a client that waits for text each calls for showing progress and avoiding timeouts.

Thanks,
Ingrid